**An unexpected `code_execution_tool_result` block**

*My parser for Claude API responses was written on the belief that code output only ever comes as `bash_code_execution_tool_result`. After I added `web_search_20260209`, it hit a block called `code_execution_tool_result`. Is that a bug?*

It's expected behavior, and your parser needs one more case. A `code_execution_tool_result` block also holds code execution output. It can appear when another tool in the request lists code execution in its `allowed_callers` setting.

The web search tool version `web_search_20260209` and later versions do exactly that by default, which explains why the block showed up once you added the tool. Handle both `bash_code_execution_tool_result` and `code_execution_tool_result` as carriers of code execution output whenever your request includes such a tool.